**I've read that some organizations can't get Claude Sheets at all, even on a plan that includes it. Is HIPAA setup the reason?**

It's one reason. Claude Sheets, the spreadsheet built into Claude, is a beta product, and it isn't yet available to organizations with HIPAA-ready configurations. That exclusion applies even though the beta covers Pro, Max, Ultra, Team, and Enterprise plans. For organizations without a HIPAA-ready configuration, settings can also keep it hidden. Owners and Primary Owners on Team and Enterprise plans turn it on or off in Organization settings > Artifacts, under Templates, and Artifacts must be on for the organization. It starts on for Team plans and off for Enterprise plans.